Forty pages of a distribution agreement sit open in Word, and an in-house counsel has been copying the main terms into a notepad by hand to brief the sales director. Claude for Word, the add-in that brings Claude into Microsoft Word (Pro, Max, Team, and Enterprise plans), handles this first pass of legal contract review. Two prompts cover it:

* "Summarize the key commercial terms: parties, term, governing law, and anything off-market."
* "Flag provisions that deviate from standard market position, ranked by severity."

Answers about the document come with clickable section citations, so counsel can check each point against the clause. The output should be verified against the company's playbook and standard positions, and it doesn't replace legal judgment. Use the add-in only with trusted documents, because counterparty files can contain hidden instructions that manipulate it.